One digit separates two keys with different jobs. A key that ends its prefix in `api03`, as in `sk-ant-api03-...`, is for calling Claude models on the Claude API and won't authenticate a Compliance API request to `/v1/compliance/*`. When the prefix ends in `api01`, as in `sk-ant-api01-...`, the key is a Compliance Access Key and does work there. The other accepted type is the Admin API key, written `sk-ant-admin01-...`. These keys aren't used on Claude Platform on AWS or Claude Models on Google Cloud (Anthropic managed), where platform credentials take their place.